**Q: What does review in the Anthropic C# SDK say about values the SDK hasn't seen yet, like a new enum member?**

Code that fails on them gets flagged. Under REVIEW.md in anthropics/anthropic-sdk-csharp, reviewers report as Important any code that fails on an enum member, union variant or field that the current version does not know. A companion rule targets hand-written lists. If someone writes out by hand a list of fields, variants or names that generated code also carries, and a missed member would cause a bug, the list is reported as Important when it has no tripwire test.